**We want to switch our organization's Claude Code managed settings mode and reorder the RBAC Groups together. Does that take two calls?**

One call is enough. The Claude beta API keeps both items in the managed settings configuration: the organization's Claude Code managed settings mode and its RBAC Group order. A `POST` to the configuration path changes the mode, the order, or both, and it does so in one atomic write. A `GET` on that path retrieves the current mode and order.

```
GET  /v1/organizations/claude_code/managed_settings/configuration
POST /v1/organizations/claude_code/managed_settings/configuration
```

Sending both changes in the same `POST` therefore writes them together.